**Q: I clicked Disconnect on the local Microsoft 365 connector in Claude Desktop on 3P. That fully ends my Microsoft sign-in, right?**

Not always. **Disconnect**, in the menu on the connector's row, signs you out of the connector and deletes the tokens it stored. If you signed in through the OS identity broker (the system account picker on Windows or macOS), the work or school account on the device belongs to the operating system and is still there afterward.

To end the sign-in in that case, do one of these:

- On Windows, remove the account in Settings under **Accounts → Access work or school**.
- On macOS, remove the account in Company Portal.
- Revoke the user's sessions in Microsoft Entra.